A news publisher gives each editorial desk's Slack channel a shared package of instructions, repositories and plugins for Claude. An engineer wants an alert when a desk gains or loses a package, and a separate alert when a package's contents are edited.

That package is a Claude Tag Bundle, called a proxy profile in Activity Feed event names. Three events cover the alerts:

* `ccr_agent_proxy_profile_bound`: a Bundle is attached.
* `ccr_agent_proxy_profile_unbound`: a Bundle is detached.
* `ccr_agent_proxy_profile_updated`: a Bundle's instructions, repositories, or plugins change.

Attaching a Bundle with the Claude Tag API, which is in beta for Claude Enterprise organizations only, records only `ccr_agent_proxy_profile_bound`. The engineer's attachment alert must therefore watch for that event, since no setting-change event such as `ccr_agent_updated` accompanies it. The feed records these events while the Compliance API is on.